A supplier's silence past an RFQ deadline does not end a sourcing event and is never logged as `declined`. The late supplier is marked `no response`, the days overdue are computed, a chasing email is drafted for the buyer, and the comparison of bids notes the absent one as missing. The event remains open until the buyer closes it or decides. Claude works this way when running the `supplier-quote-request` skill of the Claude for Manufacturing plugin.